Reading a Claude model ID back into a friendly name takes two steps: capitalize the words and turn the hyphen between the version digits into a dot. `claude-sonnet-5-5` thus reads as Claude Sonnet 5.5. An ID with a single trailing digit, like `claude-opus-5`, means Claude Opus 5, and Claude Fable 5, Mythos 5 and Sonnet 5 end the same way. This lowercase `claude-<family>-<version>` pattern describes current aliases. Use only published IDs, because incorrect guesses cause Claude API errors.